A teacher at a small rural school assembles her own science units. She wants a well-designed lesson, without jargon or unit references from a program she has never used.

If nothing in the conversation signals the OpenSciEd curriculum, the `k12-lesson-plan-creation` skill in Anthropic's anthropics/k12-teacher-skills repository treats her as "not OSE-confirmed". Claude still consults the OpenSciEd materials in the Learning Commons Knowledge Graph (Science call 2 in `learning-commons-kg.md`), but as an HQIM (high-quality instructional materials) design exemplar. It draws on their phenomenon selection, practice foci and task logic to calibrate quality, and then writes original content. The plan must not use OpenSciEd-specific terminology: no "consensus model", no driving question framing, and no OpenSciEd unit or lesson references.